A product manager has a reliable routine for writing launch briefs and wants an AI agent to follow it. He doesn't write code, and the engineering team has no time to help.

He can package the routine himself as an Agent Skill, a folder with a SKILL.md file of instructions that an agent discovers and loads on demand. According to Anthropic, product managers, analysts and domain experts can create and test their first skill in under 30 minutes using the skill-creator tool, which guides them through the process interactively. The skill-creator skill is in Anthropic's public repository.

Skills are simply files, and Anthropic says this simplicity is why creating them isn't limited to engineers. Anthropic also said it was working to make skill creation more accessible, with improved tooling and templates that let anyone capture and share expertise.